Before he writes any code, an IT administrator at a regional bank wants a checklist of what must be in place for a script that schedules video meetings and reads them back.

The meeting lifecycle examples in the Zoom plugin, a partner-built Claude plugin in anthropics/knowledge-work-plugins, list three prerequisites:

- a Server-to-Server OAuth token
- the scopes `meeting:write` and `meeting:read`, given as the minimum
- the base URL `https://api.zoom.us/v2`

The token is what each example request sends to authenticate, and the scopes are the permissions attached to it. Because the two scopes are described as a minimum, he should treat them as the least that the examples need. Every path in the examples is added to the base URL, so `/users/me/meetings` becomes `https://api.zoom.us/v2/users/me/meetings`.